**Code review not run: no policy rule uses it** is a title of the **Claude Code Review** check in Claude Code's Code Review feature. It means the repository has a Claude Approvals policy file and that policy asks for no review on this pull request, so the automatic review didn't run. Comment `@claude review` to get a review anyway. To bring automatic reviews back, name Code Review in a policy rule that has a `verdict` and matches the changed files.